**Q: Can I set effort per message on Claude Models on Google Cloud (Anthropic managed)? Which models?**

Yes, in beta. Per-message `effort` is set through `output_config` on a system message, and its beta name is `mid-conversation-output-config-2026-07-01`. On Claude Models on Google Cloud (Anthropic managed), ten models support it:

- Claude Fable 5.2 and Claude Fable 5.1
- Claude Mythos 5.2 and Claude Mythos 5.1
- Claude Opus 5.6, Claude Opus 5.5 and Claude Opus 5
- Claude Sonnet 5.6 and Claude Sonnet 5.5
- Claude Haiku 5.5

The supported models differ between platforms, so apply this list to the Anthropic managed platform specifically. Claude Platform on AWS, for example, excludes the Mythos models, while both Mythos versions above are included here.